**Q: Which date or time problems make `daily-production-report` refuse a downtime row, and why doesn't it just work out the day itself?**

The claude-for-manufacturing downtime record contract names two, and each blocks only the affected row. The first is a missing `production_day`, the date that the stoppage belongs to. Without it the row cannot be attributed to a day, and guessing moves output between days. The second is a `started_at` timestamp that is naive, meaning it has no time zone, or that is unresolved; this block follows rule 4 of the plugin's shared contract rules. Valid values from the contract's sample record look like this:

```yaml
started_at: 2026-09-08T09:12:00-04:00
production_day: 2026-09-08
```